**`partial_json` is a string on purpose**

`partial_json` is the field on an `input_json_delta` event that holds one fragment of a tool's input during Claude API streaming. Its type is string, while the `input` field in the earlier `content_block_start` event is an object, `{}`. The two types are meant to differ, since the fields do different jobs. The empty object marks the slot that the `tool_use` block occupies in the content array. The `partial_json` strings, joined in order and then parsed, build the real value of the input.